A ski resort's maintenance assistant has four recurring chores that its developer wants in one Ruby admin script: set the assistant up, change its instructions, see its history, and retire it when the season ends. In Claude Managed Agents, the assistant is an agent, and the Ruby SDK groups all four operations under `client.beta.agents`. The `create` method makes the agent, `update` changes it, `versions.list` enumerates its versions, and `archive` archives it. The last three take the agent ID as their first positional argument, so the script stores the ID that `create` returns and does not call `create` again in the request path.

```ruby
agent = client.beta.agents.create(name: "Lift Assistant", model: :"claude-opus-5-6",
  system_: "You help plan lift maintenance.")
client.beta.agents.update(agent.id, version: agent.version,
  system_: "You help plan lift and snowcat maintenance.")
client.beta.agents.versions.list(agent.id).auto_paging_each { |v| puts v.version }
client.beta.agents.archive(agent.id)
```